A customer reading the records in their own bucket might look for the tool definitions or output schemas behind their requests and fail to find them. The same goes for the system prompt and MCP server definitions written by the company that serves them. On Claude Platform, these four items are left out of what Enterprise Frontier Safeguards calls Transcripts for a customer who holds their own bucket.